**New to this. We have an OpenAPI spec and no readable docs. Which part of the Postman plugin for Claude turns that into something I can send to people?**

Use `api-documentation`. This component of the Postman plugin generates documentation from either an OpenAPI spec or a Postman collection, so your spec is a valid starting point. It also covers the steps after generation: publishing the API docs and sharing a link to them. If the spec itself needs work first, the same component applies, because `api-documentation` is also meant for defining an API contract or improving one that exists.